Claude Code excels at multi-file operations that traditionally require deep system knowledge, according to Anthropic's article on the key benefits of agentic coding. The article says it reads the entire project structure, understands build configurations, recognizes framework conventions and maintains consistency across changes. In a refactor of a data model that impacts dozens of components, Anthropic states that Claude Code ensures every reference updates correctly, all type definitions align and database migrations handle edge cases properly.